Pointing a data control at a key or bucket inside a Google Cloud project whose ownership the organization has not proved leads to an HTTP 400 response coded `gcp_project_not_verified`. Using a region code that the control does not accept from the organization also gives HTTP 400, this time coded `region_not_supported`. Both errors come from the Claude API's beta Update Google-Managed Project Data Controls endpoint, and their messages identify the field concerned.